**Building a research workspace, paper agent and benchmark with Claude**

A scientist who wants to stop re-explaining their research to Claude, get a weekly report on new papers in the field, and test new models on five tasks from their own work can build all three in one course. Along the way it covers analysis help that leaves sensitive data unshared, checkable answers that show code, assumptions and sources, and delegating an entire workflow with a test of whether its output deserves trust. The course is Claude Academy's AI Fluency for Scientists (beta).